**If I turn streaming off for my cache keep-alive, will it miss the cache?**

*All our Claude Fable 5.2 traffic streams. I know any change to the prompt prefix breaks caching, so I'm nervous about sending a non-streaming copy.*

It won't miss for that reason. Streaming is a transport option and isn't part of the cached prefix, so dropping it for one request costs you nothing.

You should in fact drop it. A keep-alive re-sends the previous request with `max_tokens: 0` to refresh a prompt cache entry's timer, and `max_tokens: 0` combined with `stream: true` is a rejected combination. Send the keep-alive with `stream` off, and keep streaming on your normal requests. The same advice holds for Claude Fable 5.1, Claude Mythos 5.2 and Claude Mythos 5.1.